**Vague prompt, no clear Zoom product named. Where does the Zoom plugin's router send it?**

It goes to `zoom-general`, along with one clarifying question. The error handling expectations in the `zoom-general` routing reference of the partner-built Zoom plugin (anthropics/knowledge-work-plugins) set this behavior for unknown or low-signal prompts, meaning prompts that give the router little to match against a specialized skill. The reference's TypeScript example adds the question to the `needsClarification` list of the routing decision whenever the primary skill ends up as `zoom-general`:

```ts
if (primarySkill === 'zoom-general') {
  needsClarification.push('Do you need SDK embed behavior, API resource automation, or event ingestion?');
}
```